**Q: I came across something called Arcjet in the Claude marketplace. What is it?**

Arcjet is a plugin in the Claude marketplace. Its listing describes Arcjet as "the runtime security platform that ships in your AI code." The description emphasizes both where and when the checks run. Arcjet offers "real-time security building blocks you call inside your app, before an action happens." In other words, the protection is something your own application code invokes, and the call comes ahead of the action being protected. The same listing names the jobs these building blocks do: detecting prompt injection, authorizing agent tool calls, redacting sensitive data, and blocking bots and abuse.